**Instructions for Claude**

**Instructions for Claude** is the box in **Settings > Your Claude** where a user of Claude Desktop on third-party (3P), with sessions running on the device, edits their instructions. Any text the user previously entered under **Global instructions** appears in this same box. Once the user saves, the app keeps that earlier text in the box and empties the `CLAUDE.md` file where the text had been stored.